Setting up prompt caching with the Claude Java SDK involves placing a marker and then checking the outcome. The marker can sit on a text block, on a tool definition or on the request as a whole, since the builders of `TextBlockParam`, `Tool` and `MessageCreateParams` all offer `.cacheControl(CacheControlEphemeral)`. The check uses the usage data of the Claude API response, where cache hits are verified with `cacheReadInputTokens()` and `cacheCreationInputTokens()`.

```java
System.out.println("read: " + response.usage().cacheReadInputTokens());
System.out.println("created: " + response.usage().cacheCreationInputTokens());
```